**Anthropic Java SDK: `apiKey()`, `authToken()` and `baseUrl()`**

`apiKey()`, `authToken()` and `baseUrl()` are the builder methods that set the credential and the base URL on a Claude API client in the Anthropic Java SDK. Each has a matching Java system property and environment variable.

| Builder method | System property | Environment variable | Default |
| --- | --- | --- | --- |
| `apiKey()` | `anthropic.apiKey` | `ANTHROPIC_API_KEY` | None |
| `authToken()` | `anthropic.authToken` | `ANTHROPIC_AUTH_TOKEN` | None |
| `baseUrl()` | `anthropic.baseUrl` | `ANTHROPIC_BASE_URL` | `"https://api.anthropic.com"` |

Only the base URL has a default value. `AnthropicOkHttpClient.fromEnv()` builds a client from the system properties or the environment variables.